**Retrieve a Memory Version (Amazon Bedrock, beta)**

Retrieve a Memory Version is a beta Claude API endpoint on Amazon Bedrock that returns one version of a memory held in a memory store. A memory version is a single entry in a memory's history, recording one change and who made it. The endpoint uses the GET method, and its path carries the ID of the memory store followed by the ID of the version:

```
GET /anthropic/v1/memory_stores/{memory_store_id}/memory_versions/{memory_version_id}
```